**Q: Am I right that a CI gate for a commerce agent should look at cost and caching as well as whether the tests pass?**

Yes. Anthropic's "A guide to the anatomy of effective commerce agents" (September 2, 2026) recommends gating on three measures: the pass rate over a few trials, the cache hit rate, and the cost per turn. The CI run normally uses a selected set of cases and not the whole suite. For that reason the guide also calls it good practice to run the full eval suite nightly and before every release. Those full runs are where cross-team regressions, in which one team's change breaks another team's behavior, are caught.